# Briefing: the Knowledge Graph reference file in `k12-lesson-differentiation`

`k12-lesson-differentiation` is one of four agent skills in the GitHub repository anthropics/k12-teacher-skills, the skills included with Claude for Teachers. It adapts an existing lesson into below-, at- and above-proficiency versions. Among its references is `learning-commons-kg.md`, which sets out one call sequence per subject for the Learning Commons Knowledge Graph (KG), a connector that gives Claude access to academic standards across all 50 states.

**When the file applies.** Step 2 of the skill reads it only if the KG connector is available. Without the connector, the file is skipped entirely and the fallback in SKILL.md Step 2 takes over.

**How binding it is.** With the connector present, querying the KG before drafting is mandatory. The skill labels a missing call "a critical failure."

**Tools listed for Mathematics.**
- `find_standard_statement`
- `find_standards_progression_from_standard`
- `find_misconceptions_for_standard`
- `find_learning_components_from_standard`
- `find_curriculum_lessons`
- `find_materials_for_lesson`

**How the math calls are grouped.** The standard is resolved first, which yields its identifier, `caseIdentifierUUID`. Four calls need nothing but that identifier: backward progression, forward progression, misconceptions and learning components. The skill tells Claude to send them together as a single parallel batch. The lookup of Illustrative Mathematics lesson materials stays outside the batch and follows its own lookup modes and teacher confirmation.

**When a math lesson is differentiated without the KG.** The instruction is to work from best knowledge and to disclose this in a footer on the teacher plan: "Generated without the Learning Commons KG. Prerequisite grounding and misconceptions reflect general best practice."